# How to let a team close Code Review findings in Claude Approvals

A classifier in Claude Approvals can report findings as review threads, and policy conditions can read the severity of the ones still open as `.severity`. A person's resolve lowers `.severity` only when a rule's `findings` key lists who may close findings. Closing means resolving the thread or using `@claude approvals resolve`.

**1. Pick an eligible rule.** The rule must omit the `if` key, cover the finding's file, and sit in the policy file that decides for that file.

**2. Add `findings` beside `verdict`.** This lets `acme/leads` close Code Review's findings, unless the person is one of the pull request's authors:

```yaml
# in .claude/approvals.yml, on a rule with no if, beside verdict
    findings:
      resolution:
        claude/code_review: [acme/leads, "!pr/authors"]
```

**3. Consider the other `resolution` values.** The example uses a map from classifier names to people lists, where a people list names accounts such as teams or logins. The alternatives are:

* A single people list for all classifiers' findings. With `resolution: humans`, people with write access can close them, including the author.
* A list of `{ if, from }` sets, which chooses people by condition.
* `nobody`, under which a person's resolve alone leaves the finding open. A classifier can still close findings that it reported.

**4. Check overlapping rules.** A person's resolve alone closes a finding only when that person is in every list that applies to the file.

**Warning.** The people you list can close findings without fixing anything, which lowers `.severity` and can turn a failed review into a pass. Keep `findings` lists short.